A portfolio-wide report on legal holds comes from reading the matter log, `_log.yaml`, and no individual matter has to be named to get it. In the Litigation Counsel plugin (`litigation-legal`) of anthropics/claude-for-legal, that report is what `--status` returns when used without a slug:

```
/legal-hold --status
```

The other three flags of `/legal-hold` are `--issue`, `--refresh` and `--release`, and the full argument pattern is `[slug] [--issue | --refresh | --release | --status]`. Leaving the flag off causes the skill to prompt.